**How do I tie agent tool calls to a specific end user in telemetry?**

*Multi-tenant app, Claude Agent SDK, OpenTelemetry export already works. Need tool calls and MCP activity attributed per user. Can I just concatenate the IDs into a variable?*

Inject the end user's identity as resource attributes (key-value pairs applied to the telemetry the agent emits) by setting `OTEL_RESOURCE_ATTRIBUTES` on each `query()` call. Keys such as `enduser.id` and `tenant.id` identify the requesting user and tenant. Plain concatenation is the part to avoid: `OTEL_RESOURCE_ATTRIBUTES` reserves commas, spaces, and equals signs, so percent-encode every value before interpolating it. Use `quote` from `urllib.parse` in Python or `encodeURIComponent` in TypeScript. Without these attributes, the built-in identity attributes point to your service's credential rather than the end user.